Files move in both directions between a developer's application and a Claude Managed Agents (beta) session running in Anthropic's cloud sandbox. Inbound, reference data is uploaded to the Files API and mounted as a resource. Outbound, the developer lists and downloads the agent's artifacts through that same API afterwards, with no separate upload step. The automatic capture covers files that the agent saves under `/mnt/session/outputs/`, a path that is absent from self-hosted sandboxes.